**Every known cause ruled out, and the error remains**

Late on a Thursday, Elena has checked DNS, her firewall rules and her redirects for the MCP server that connects her company's shipping tracker to Claude. Nothing matches, yet the connector still shows an error on claude.ai. She is about to write a long message describing the symptoms from memory.

For a Claude connector error that none of the documented causes explain, the MCP server developer has two steps, in order. First, Elena runs the diagnostic checklist from Anthropic's connector troubleshooting guide. Second, if the failure persists, she reports the problem to Anthropic and includes the reference ID that comes with the error. She should copy that ID from the error itself before writing the report. This path applies to custom connectors and directory connectors alike, whether the error appeared on claude.ai or in the desktop app.